**Our team reaches Claude through Google Cloud, the Anthropic managed option. What URL and auth do I use to read a user profile there?**

On Google Cloud (Anthropic managed), the request goes to `claude.googleapis.com`, with your project in the path and the location set to `global`. The Get User Profile path, from the beta part of the Claude API reference, follows `claudeOrganization/invoke`:

```bash
curl https://claude.googleapis.com/v1/projects/$ANTHROPIC_GOOGLE_CLOUD_PROJECT/locations/global/claudeOrganization/invoke/v1/user_profiles/$USER_PROFILE_ID \
    -H 'anthropic-version: 2026-10-21' \
    -H "Authorization: Bearer $(gcloud auth application-default print-access-token)"
```

Two headers are sent. One sets `anthropic-version` to `2026-10-21`. The other is `Authorization`, whose bearer token is the access token printed by `gcloud auth application-default print-access-token`. Set `USER_PROFILE_ID` to the profile's `uprof_` ID before running the command.